A construction permitting tool needs Claude to complete PDF applications. The developer has guides, examples and Python helpers, and has been pasting the helper code into his instructions.

A complete Agent Skill directory gives each item its own place:

```text
pdf/
  SKILL.md
  FORMS.md
  reference.md
  examples.md
  scripts/
    analyze_form.py
    fill_form.py
    validate.py
```

`SKILL.md` carries the main instructions and loads when the Skill is triggered. The form-filling guide `FORMS.md`, the API reference `reference.md` and the usage examples in `examples.md` load as needed. In `scripts/`, `fill_form.py` fills forms and `validate.py` does validation. A utility script such as `analyze_form.py` is run rather than loaded into context, so he can remove the pasted code from his instructions and tell Claude to run the script.